A litigation paralegal has one folder of deposition transcripts she wants help summarizing. Her laptop holds thousands of other files, and she is curious whether the new desktop app will look through all of them.

It will not. Anthropic's Claude for legal adoption roadmap states that Claude Cowork only reads files in folders that the user explicitly grants access to from inside the application. There is no background indexing of the user's drive. Access is scoped per user, the same way modern desktop applications handle file permissions on macOS and Windows. To get started, she opens Cowork and grants access to the transcripts folder. Cowork can then read the files in that folder, and the folders she has not granted remain unread.